**Q: We're planning a multi-site trial. My reading of the clinical-trial-protocol skill's compliance guidance is that only the lead institution needs a Federal-Wide Assurance. Correct?**

That is mistaken. The Statement of Compliance guidance in the clinical-trial-protocol skill, part of Anthropic's anthropics/healthcare repository, says that each engaged institution must have a current Federal-Wide Assurance (FWA), issued by the Office for Human Research Protections (OHRP).

The same guidance places a second duty on each engaged institution. It must provide the protocol, the associated informed consent documents and the recruitment materials for review and approval by an appropriate Institutional Review Board (IRB) or Ethics Committee (EC) registered with OHRP.